**Publishing the URL that agents call**

The owner of an MCP server used by agents in a self-hosted Claude Managed Agents deployment has two facts to publish. One is the URL that agents call, placed in `resource`. The other is the exact issuer URL of the authorization server that accepts the deployment's workload authorization grants, added to `authorization_servers`. Both are served without a redirect at the well-known address and at whatever `resource_metadata` address a `401` gives. The document that holds them is RFC 9728 metadata.